**I have thousands of Claude projects to tag. Can I batch them in one Admin API call, and do project tags have their own rate limit?**

You can't batch projects together. In the project tags beta, each request names one project or adds one value. Tagging 2,000 projects takes at least 2,000 requests, and adding 500 values to a tag key's list takes 500.

Those requests count toward your organization's Admin API rate limit, so plan the bulk job around that limit. Count the projects and the new values first to know how many requests you need. Within one project you can combine changes, since a request to set tags accepts up to 64 tag keys, removals included.